**The `tool_result` block built from a returned MCP result**

`tool_result` is the Anthropic Messages API block that carries a tool's output back to Claude. When `callTool` returns a result, the TypeScript client in the "Build an MCP client" tutorial (Model Context Protocol docs, 2026-07-28) builds one from three pieces: the id of the `tool_use` request, the content converted by the helper function `toolResultContent`, and an error flag. MCP spells that flag `isError`, while the Messages API spells it `is_error`.

```typescript
toolResults.push({
  type: "tool_result",
  tool_use_id: toolUse.id,
  content: toolResultContent(result),
  is_error: result.isError === true,
});
```